Kenji, a backend developer, used to ask `@Claude` in his team's Slack channel to fix bugs in their repository, and it worked because he had linked his own account. The morning after his company switched versions, the same request went nowhere: Claude had no repository to clone.

This is expected with Claude Tag, the New version of the Slack app. It begins with no access of its own. GitHub repositories and other connections from individual users' linked accounts do not carry over, so a code request in a switched channel has nothing to clone until someone configures access. Kenji's personal link doesn't fix it for the channel. An admin needs to add connections through the Claude Tag setup and configure GitHub access for code work specifically. Planning this step before announcing the switch spares developers the surprise.